**My database of restricted Claude API users will be built purely from webhook events. Anything that design misses?**

It misses every earlier enforcement action, meaning a restriction or ban on a user profile. You get no `user_profile.enforcement_action_opened` event for an action that opened before you registered your endpoint, or before Anthropic turned on event delivery for your organization.

Those actions still appear on the profiles, so seed the database by listing profiles with both filters:

```
enforcement_status[]=restricted&enforcement_status[]=banned
```

Request pages until `next_page` is `null`, and leave `user-profiles-2026-09-04` and earlier user profiles betas out of `anthropic-beta`, or the filter returns a `400`. Also note that user profile event delivery isn't live in organization webhooks (beta, header `webhooks-2026-10-07`), so Anthropic sends none of these events.